`CLAUDE_CODE_SYNC_SKILLS` is an environment variable that, at `1`, makes Claude Code download the skills enabled for your claude.ai account. It requires claude.ai authentication. Using it in an interactive session also requires v2.1.323 or later. A terminal session in which you sign in with your claude.ai account syncs these skills even without the variable.

```bash
export CLAUDE_CODE_SYNC_SKILLS=1
claude
```